Coinbase's help center search is one of three key systems where the cryptocurrency exchange integrated Claude, as described in Anthropic's case study. Claude has two functions there: enhancing the relevance of results and generating concise answers. To do so, the search draws on Coinbase's existing knowledge bases and customer data.